A spreadsheet add-in currently calls Claude with keys that customers supply. One customer asks whether the settings on its own Claude organization will still govern the traffic if it stops handing over a key and approves billing instead.

They won't. Moving a customer from their own Claude API key to Linked billing, part of Claude Platform OAuth (beta, subject to change), makes the requests run in your organization. Your rate limits and your data terms apply to them. These customer arrangements don't apply:

- zero data retention
- business associate agreement (BAA)
- customer-managed encryption keys (CMEK)
- IP allowlist

The add-in's developer should weigh this before the move: compare the customer's traffic with the rate limits of the add-in's own organization, and tell the customer whose terms would cover the requests.